**Q: Reading my test transcripts, I noticed every run wrote nearly the same Python helper from scratch. What does skill-creator say to do about that?**

Bundle it into the skill. The skill-creator skill from Anthropic's claude-plugins-official repository tells Claude to check test-run transcripts for repeated work: whether the subagents running the test cases independently wrote similar helper scripts or took the same multi-step approach. Its example is all 3 test cases producing a `create_docx.py` or a `build_chart.py`, which it calls a strong signal that the skill should bundle that script.

The fix has three parts. Claude writes the script once, puts it in `scripts/`, and tells the skill to use it. Future invocations then don't have to reinvent it.